Before each demo of his TypeScript support agent, freelance developer Kwame renames his `~/.claude/settings.json` and moves the project's CLAUDE.md out of the folder, so that his personal setup doesn't color the results. Twice he has forgotten to put them back.

The Claude Agent SDK offers a direct way to do this. The `settingSources` option of `query()` decides which filesystem settings are loaded, and leaving it out loads user, project, and local settings. Passing an empty list runs the agent isolated from them:

```typescript
import { query } from "@anthropic-ai/claude-agent-sdk";

const result = query({
  prompt: "Hello",
  options: {
    settingSources: []
  }
});
```

Kwame can now leave his files where they are. One limit remains: `settingSources` does not control every input, and some are still read even when its value is `[]`.